**Who must link again after the billing account is replaced**

The way a customer is billed decides how much work follows when a Claude Platform OAuth app (beta) gets a different billing account. A customer billed through their own OAuth tokens has to be linked again. A customer billed only with the operator's own credential needs no further step once the back end authenticates as the replacement, which has to belong to the app's default workspace (where requests with customers' own access tokens run). These are the Linked billing recovery steps for a changed operator service account.